# Behavior specification for a mock of the Safety Case respond call

A real response closes a Safety Case for good, so a team that automates responses can test its code against a mock. This table lists what such a mock should return to imitate the respond call of the Safety Cases API (beta, part of the Compliance API). A Safety Case is a case that Anthropic sends for the organization to investigate, and `determination` is the judgment on it as a whole.

| # | State before | Request | Mock returns |
| --- | --- | --- | --- |
| 1 | Open | `violation` with `["cyber"]` | 200, closed Safety Case |
| 2 | Open | `violation` with `["other"]` | 200, closed Safety Case |
| 3 | Open | `violation` with `["benign"]` | 400 |
| 4 | Open | `violation` with `["undetermined"]` | 400 |
| 5 | Open | `no_violation`, `policy_categories` omitted | 200, closed Safety Case |
| 6 | Open | `no_violation` with `[]` | 200, closed Safety Case |
| 7 | Closed by row 1 | Row 1's request repeated | 200, nothing changes |
| 8 | Closed by row 1 | Row 5's request | 400, `case_closed` |

Rows 1 to 4 reflect the category rules: a `violation` takes one to four confirmed categories in `policy_categories`, `other` covers findings that fit no category, and `benign` and `undetermined` are refused. Rows 5 and 6 are the two accepted ways to report that no violation took place.

Row 7 is the reason that retrying an identical request is safe. Row 8 puts its code in `error.details.error_code`, and it applies to any other valid response sent after closing.

One more scenario deserves a test: a Safety Case that was first answered with a file. Anthropic counts the first response on either route, so a different API response should then get `case_closed` as well.